Five platforms carry Claude Mythos 5 for verified organizations, yet only two ID strings are needed to address it. Requests through Microsoft Foundry, through either Google Cloud option (Claude Models on Google Cloud, Google managed or Anthropic managed) or directly through the Claude API name the model as `claude-mythos-5`. The fifth platform, Amazon Bedrock, expects `anthropic.claude-mythos-5`.